**Why the Cookbook RAG system leans toward recall**

Readers comparing retrieval scores in the Claude Cookbook's retrieval augmented generation (RAG) guide should know that its system is tilted toward recall rather than precision. Recall counts how many of the correct document chunks were fetched, whereas precision counts how many of the fetched chunks were correct. The guide warns that precision numbers may be affected by one design choice. That choice is its minimum chunk retrieval, set at 3 chunks for every query.